**Q: Does Blackthorn Forge MCP keep its own copy of our CRM data somewhere?**

Blackthorn says it does not. According to the company, Salesforce stays the system of record, meaning the authoritative home of the data, when Claude works through Blackthorn Forge MCP. Reads and writes go through standard Salesforce APIs, and they land in the Blackthorn-managed objects that your team already uses. Blackthorn states that there is no shadow database, which would be a second store kept alongside Salesforce, and no bulk copy of your CRM data. A record that Claude creates or updates through this MCP server is written to Salesforce itself.